Claude Fable 5.2 has the lowest batch price of the three Fable models. Through the Message Batches API, which runs Claude Messages requests asynchronously at half the standard price, it costs $4 / MTok for input and $20 / MTok for output, where MTok is a million tokens. Claude Fable 5.1 and Claude Fable 5 both cost more, at $5 / MTok for input and $25 / MTok for output.